**Is `url_policy` basically a firewall for the agent's browser?**

No, it isn't a network control. In the browser toolset (beta, in Anthropic's Python and TypeScript SDKs), a URL policy is a function that you pass as `url_policy` in Python or `urlPolicy` in TypeScript. Before your driver's `navigate` method runs, the SDK calls that function with two arguments: the call's context (a `BetaURLContext`) and the URL as Claude wrote it. The URL in each `navigate` call is all that the policy checks.

You write the function yourself, and making it ready for production is your responsibility. For network-level blocking, use egress rules on the container that runs the browser.